**Q: Our CI system issues its own OIDC tokens. How do I tell Anthropic that my organization trusts that identity provider?**

Register it as a federation issuer. In the Claude API, the beta Create Federation Issuer endpoint, `POST /v1/organizations/federation_issuers`, records an OpenID Connect (OIDC) issuer that Anthropic will trust for workload identity federation (WIF) in your organization. Authenticate with an OAuth access token that has the `org:admin` scope, because Admin API keys are not accepted. This request registers GitHub Actions, with `$OAUTH_TOKEN` holding that access token:

```bash
curl https://api.anthropic.com/v1/organizations/federation_issuers \
    -H 'Content-Type: application/json' \
    -H 'anthropic-version: 2026-10-21' \
    -H "Authorization: Bearer $OAUTH_TOKEN" \
    -d '{
          "issuer_url": "https://token.actions.githubusercontent.com",
          "name": "github-actions"
        }'
```

The response is a `BetaFederationIssuer` object describing the registered provider.